After a file is attached to an open Managed Agents session, the attachment has an identifier of its own, and detaching it later calls for that identifier. Java code obtains it from the return value of `client.beta().sessions().resources().add(...)`, a beta method in the Anthropic SDK. The returned resource object's `resource.id()` begins with `sesrsc_`, as in `"sesrsc_01ABC..."`.

```java
var resource = client.beta().sessions().resources().add(session.id(), ResourceAddParams.builder()
    .betaManagedAgentsFileResourceParams(BetaManagedAgentsFileResourceParams.builder()
        .fileId(file.id())
        .build())
    .build());
String resourceId = resource.id(); // starts with sesrsc_
```